**Q: I'm in-house and ip-legal's infringement triage hasn't asked me about a "matter". My guess is that feature is off by default for in-house users. True? And what changes if it's on?**

True. In claude-for-legal's infringement-triage skill, `Enabled` under `## Matter workspaces` defaults to `✗` for in-house users, so practice-level context is used and the matter machinery stays invisible.

With workspaces enabled and no matter active, Claude is told to ask which matter applies; you run `/ip-legal:matter-workspace switch <slug>` or say `practice-level`. It is then told to load the active matter's `matter.md` for context and overrides and to write outputs to `~/.claude/plugins/config/claude-for-legal/ip-legal/matters/<matter-slug>/`. It must never read another matter's files unless `Cross-matter context` is `on`.